Qodo is an Anthropic customer that uses Claude for more than writing code. According to Anthropic's customer story on the company, Qodo has Claude automatically review, test and validate code so that it meets production requirements, and it applies those checks to code written by humans as well as code written by AI. The company set out to close a specific gap: AI coding tools let developers write code much faster, but that output is often deployed without proper review, testing or checks against company standards.